**Everything I've stored for a control predates the `attested_at` that the Security posture endpoint shows. Which path does that take?**

It is a Look into that follows the placeholder rules, the same as having no stored activity while an `attestation` is present. Read the Compliance API Activity Feed again, and store and flag a placeholder (a stand-in for the missing activity) only if nothing arrives within 15 days; on your first run, store it at once without review.

A second case takes this path: `status` is `failed` with a `null` `current_value`, and your newest stored activity is absent or has a value other than `control_failed`. Your store then lacks an attestation as Failed. Besides following the placeholder rules, act once when `status` leaves `failed`.